A screen that scores a target's known partner no differently from a shuffled sequence gives little information about new designs either. For that reason, controls (known binders and non-binders of the target) should be run through exactly the same screen ahead of the candidates, with their results placed next to the panel's in the validation dossier. Anthropic's Binder Gauntlet guide, which accompanies the `binder-gauntlet` skill for de novo miniprotein binder design, lists this among the signs of a good run.